**My connection to a Managed Agents session dropped. How do I catch up without losing anything?**

Combine a new stream with the session's event history. A Claude Managed Agents (beta) stream delivers only events emitted after it opens, so a new stream alone leaves a gap. Follow this order:

1. Open a new stream on the session.
2. List the full event history, and use it to seed a set of event IDs that you've seen.
3. Tail the live stream, skipping any event that the history list already returned.

Opening the stream before listing means that events emitted during the list call are covered. The ID set filters out events that appear in both places.